**Q: My Claude Messages API call failed because an image was too big. Does the error say how large images are allowed to be?**

It does, when the error details are an `ImageDimensionsTooLargeErrorDetails` object. You can recognize that object by `error_code: "image_dimensions_too_large"`. Its `max_side_length_pixels` field is a number that gives the limit the images exceeded, defined as the largest width or height, in pixels, that an image on this request may have. The one figure covers both width and height. It is stated for the request that failed, so read the value from that error's details when you decide how far to resize.